# Time in Claude Enterprise analytics: window, bucket and page

Three separate ideas govern how time works in a usage or cost query. Keeping them apart makes the move from the legacy Claude Enterprise reports to the beta Usage and Cost Analytics API easier to follow.

**The window** is the range between `starting_at` and `ending_at`. Its limits are identical in both APIs: the same earliest date, a lookback of 456 days, and a span of 31 days per request.

**The bucket** is the slice of time that each figure covers. On `usage_report` and `cost_report`, the parameter is `bucket_width`, and leaving it out gives `1d`. On `/analytics/usage` and `/analytics/cost` it is `time_bucket_width`, which takes the same values and is optional. Setting it brings two stricter rules. `ending_at` must be sent, and `1m` buckets may cover no more than 24 hours in one request, where the legacy pair allowed up to 31 days.

**The page** is what `limit` sizes. The legacy pair count buckets, and the new endpoints count rows. Cursor rules and the organization-level rate limit don't change.

The unit of paging differs because the response is organized differently. `usage_report` and `cost_report` return buckets from oldest to newest, empty ones included, and each bucket is cut off at its top 100 groups. The Usage and Cost Analytics API returns a flat list ranked by `order_by`, with a row for every combination that has data, which suits an organization that needs all groups in all buckets. Each row states its own `starting_at` and `ending_at`, with dimensions under `group` and metrics under `usage` or `cost`. A parser has to learn these new locations, while the metric and amount fields, the user `actor` fields and `data_refreshed_at` carry over.